A long list of isolated flaws does not show which weaknesses link together into a real route to a company's systems. Seeing those links is what a feature named attack path discovery is for. It belongs to Rubrik Code Guardian, an AI code security service that uses Claude, and the Claude Marketplace listing for the product presents it as a view of connected weaknesses in place of a catalog of unrelated ones.